The local session list endpoint in the Claude Compliance API is the check to run after a `Local session not found.` 404:

```text
GET /v1/compliance/apps/sessions/local
```

Look for the session ID among these sessions, which ran on users' machines. If it no longer appears, either its content has aged past retention or it is no longer in an organization your key can read. The transcript can't be retrieved in either case, so take the ID out of your queue.